To remember how many times a Claude request has been tried, the developer of a PHP genealogy site plans to write a counter onto the settings object that the request hook receives.

The observation behind the plan is right, but the storage place is wrong. In the Anthropic PHP SDK, middleware (code wrapped around each HTTP request) sits inside the retry loop. It executes once per HTTP attempt and again on every retry. By default the SDK retries certain errors up to two times, so one `messages->create` call can run the hook three times.

The settings object is the request's `Anthropic\RequestOptions`. A single instance is shared by all of those attempts and by every middleware in the chain, so middleware must treat it as read-only. The counter belongs somewhere the app owns, such as a property on the middleware class.